CourtListener is the research tool named in the README of Anthropic's claude-for-legal Product Counsel Plugin, which advises connecting a research tool first because the plugin's citation guardrails depend on it. Without one, every citation is tagged `[verify]`, and the reviewer note above each deliverable records that sources weren't verified. The skills work either way; a research tool just shifts verification work off the user.